Sending `speed: "fast"` has different results on two older Opus models. Claude Opus 4.6 accepts the request and serves it at standard speed, whereas `claude-opus-4-7` answers with an error after the removal date of July 24, 2026. That date was announced on June 25, 2026, when Anthropic deprecated fast mode for Claude Opus 4.7. Applications that need the faster speed should move to fast mode on Claude Opus 4.8.